**Q: I assumed a deployment would have a flat `agent_id` string, but my parser can't find one. How does it point to its agent, environment and vaults?**

In the Claude API's Managed Agents beta, the sample Get Deployment response uses a different shape for each of the three references:

```json
{
  "agent": {
    "id": "agent_011CZkYpogX7uDKUyvBTophP",
    "type": "agent",
    "version": 1
  },
  "environment_id": "env_011CZkZ9X2dpNyB7HsEFoRfW",
  "vault_ids": [
    "vlt_011CZkZDLs7fYzm1hXNPeRjv"
  ]
}
```

The agent is a nested `agent` object that holds an `id` beginning with `agent_`, the value `"type": "agent"`, and a `version` number, here 1. The environment is a single string in `environment_id`, beginning with `env_`. Vaults appear as an array, `vault_ids`, whose entries begin with `vlt_`. Read the agent's ID from `agent.id` in the result of `GET /v1/deployments/{deployment_id}`.